The job-post-builder offer letter template in Anthropic's Small Business plugin asks the candidate to accept by signing and returning the letter by an offer expiration date. Its field reference table describes `[OFFER EXPIRATION DATE]` as typically 3–5 business days from sending. Below that request sits a placeholder, `[DOCUSIGN ENVELOPE LINK — paste here before sending]`, which is filled in after the .docx has been uploaded to DocuSign and before the letter goes out.